Where should the cache markers go? A recycling plant's developer has a tonnage-entry agent whose turns often contain a click, some typing and a screen capture together, and she has been marking all three results.

Prompt caching allows four `cache_control` breakpoints. With Claude's computer use tool, a turn holding several calls is a batch action, and several breakpoints inside one batch action act as a single breakpoint while each still counts toward the four. Her three markers therefore do the work of one. The effective layout puts one breakpoint after the system prompt and tool definitions. Up to three more go on the most recent turns, one per turn, each on that turn's last `tool_result` block. Those three advance every turn, so her loop moves them forward as new results arrive.